**I have about 800 product descriptions to run through Claude, and nothing is urgent. Is there a cheaper way than calling the API 800 times?**

Yes. Put them in a Message Batch, which sends many requests to the Claude API together in one call. Every request inside a batch costs 50% less than the same request sent as a standard request.

The lower price comes with two trade-offs. Replies can take as long as 24 hours to arrive, and they come back in any order, so you can't assume the first result belongs to the first description. Give each request a `custom_id` (an ID you choose, which is returned with its result) and use that ID to match each reply to the description it came from.